**Q: I found a support-desk runbook in Anthropic's single-agent-loop-kit repo. What is it for, and is Tamberwick Home a real customer?**

Tamberwick Home is made up. It is a fictional appliance retailer that serves as the example in `examples/support-desk/RUNBOOK.md`, in the GitHub repository anthropics/single-agent-loop-kit. Its support agent lives in `app/` and is a multi-agent system, with a router in front of six specialist subagents.

The runbook has Claude Code do three things with that system: audit it, fold one subagent, and show the before and after numbers. The example's README describes `app/` as the "before" system, with its gaps left in for the audit to examine, and says not to copy it as a starting point.